Two prototypes of an airline-crew layover helper describe the same lookup in a few characters. Under the Claude Agent SDK, the Python one passes `{"city": str}` to `@tool`, and the TypeScript one passes the zod shape `{ city: z.string() }` to `tool()`. The team needs one description that a hosted agent can use.

Claude Managed Agents (beta) takes a custom tool, a tool whose function your own code runs, as an entry in the agent's `tools` list. The entry has four fields: `type` set to `"custom"`, `name`, `description` and `input_schema`. The arguments are written out as JSON Schema, as in this Python dictionary:

```python
{
    "type": "custom",
    "name": "get_weather",
    "description": "Get the current weather for a city.",
    "input_schema": {
        "type": "object",
        "properties": {"city": {"type": "string"}},
        "required": ["city"],
    },
}
```

The list goes to `client.beta.agents.create(...)` as `tools`.